The `Activity` object is what the Activity Feed of Anthropic's Compliance API returns, and it is the same under both consumption patterns. Window polling, bounded by `created_at.gte` and `created_at.lt`, and cursor-driven incremental reads deliver identical objects. The patterns differ in the state that the client persists between calls. In cursor-driven reads, for example, the client saves a cursor from one response and supplies it on the following request.